**What's the right way to name files on disk when I bulk-download chat attachments through the Compliance API?**

Set the name yourself. Claude Enterprise Compliance API file downloads send the name in the `filename*` form of `Content-Disposition`, and curl's `--remote-header-name` (`-J`) option doesn't read that form, so pass `--output`. A script can take the name from the file's `filename` field, found in the chat messages or Get file metadata response, or it can decode `filename*`.

Whichever route you take, treat the name as untrusted before it becomes an output path:

- Drop any directory part and keep the base name only.
- Allow only characters that are safe on your filesystem.
- Refuse any name whose first character is `-` or `.`.